An audit of the commands that Claude Code ran and the files that it touched starts by setting the environment variable `OTEL_LOG_TOOL_DETAILS=1`. The event to query then depends on the outcome. A Bash command that was rejected is found in `tool_decision`, where the attribute to read is `tool_parameters`. A call that was executed is found in the other OpenTelemetry event, which has `tool_parameters` and is the only one of the two with `tool_input`. That event is `tool_result`.